**How to set up Claude for Manufacturing**

These steps apply to Claude for Manufacturing, Anthropic's plugin for manufacturers, as described at its launch on November 12, 2026.

1. **Check the plan.** The setup steps are for users on Team or Enterprise plans.

2. **Install the plugin and start setup.** After installing it, tell Claude, "Set us up."

3. **Name your systems.** Claude asks which systems the team uses. The plugin reads a manufacturer's own records through four connectors, which are links to Autodesk Fusion, Infor, Microsoft 365 and Oracle NetSuite.

4. **Read the results.** Claude tests the connectors and reports which of the plugin's skills can't fully run yet.

5. **Cover systems that have no connector.** Save regular exports from those systems to Microsoft 365. Claude works from the exported files to draft a quote or compile a production report. A plant manager's report of that kind shows output against target, equipment downtime, and what the downtime and missed output cost.

6. **Decide what you need from Infor.** The Infor connector in Claude for Manufacturing is for looking up records, so buyers and planners can check purchase orders and stock before they act. Making changes in Infor from Claude is done with a separate plugin from Infor itself, which Anthropic's launch announcement said Infor was also releasing.